Why would a Transcript's `request.metadata.user_id` start with `sesn_` when your application uses its own user IDs? In Enterprise Frontier Safeguards (beta), where a Transcript is the readable copy of a Safety Case message, that value is a session's ID. The same file has a `null` `response`, and its `request.messages` contains placeholder text that tooling should not parse, since the wording may change. Check `request.model` to confirm the cause: the value `claude-managed-agents` means the message came from a Claude Managed Agents session.